An agent that checks its work against your criteria and tries again needs no retry loop in your own code on Claude Managed Agents. You write a rubric, the harness grades every iteration against it, and the agent keeps revising until the work passes. Three iterations are allowed by default, and you can set a different number up to 20. The event that starts this behavior is `user.define_outcome`, and the optional field holding the number is `max_iterations`.